A developer building a flight-rebooking chatbot in Python wants Claude to know the time, so the system prompt opens like this:

```python
system = f"Current time: {datetime.now()}\n" + airline_policies
```

The long policy text is now processed at full price on every call. Claude API prompt caching reuses a prompt prefix only when its bytes match an earlier request exactly, and this line makes the prefix different each time.

`Date.now()` and `time.time()` in a system prompt do the same damage. So do `uuid4()`, `crypto.randomUUID()` and request IDs placed early in the content, since each makes the request unique.

The repair is to leave the policies fixed in the system prompt, mark them with a `cache_control` breakpoint (the marker ending the cached portion), and send the current time in a message after the last breakpoint. A request ID that Claude never uses can be removed.